Access Transparency turns on one workspace at a time and can't be turned off. It records Anthropic personnel access to the data it covers. On Claude Platform and Claude Models on Google Cloud (Anthropic managed), the triggers are turning on Enterprise Frontier Safeguards (EFS, in beta), attaching a customer-managed key, or turning off Anthropic Human Review. On Claude Platform on AWS, the triggers are turning on EFS or attaching a customer-managed key. If you offer EFS to customers, different rules apply only in the organization that carries their traffic.